# Design note: tracking long-lived Claude Code sessions

A platform team runs Claude Code sessions that are resumed often, some of them as background agent sessions, and wants to follow the work across restarts and attribute usage. Three changes from June 2026 support the design.

## One session identifier after a resume

The team's stdio MCP server writes its own log, and so do its hooks. Claude Code 2.1.163 (June 4, 2026) made stdio MCP servers receive the same `CLAUDE_CODE_SESSION_ID` as hooks and Bash on `--resume`. The design therefore uses that variable to match the server's log lines with those of hooks and shell commands in a resumed session. The change named stdio servers only, so the design assumes nothing about other kinds of MCP server.

## Custom labels on usage metrics

Usage has to be reported per team and per repo. Claude Code 2.1.161 (June 2, 2026) began including the values of `OTEL_RESOURCE_ATTRIBUTES` as labels on metric datapoints, which made slicing by custom dimensions of that kind possible. The design puts the team and repo names in that environment variable.

## Updates without a cold restart

Claude Code updates may arrive while background agent sessions exist. As of 2.1.163, those sessions updated to the new version in the background, and a developer who opened one after an update no longer waited on a cold restart.

The design sets 2.1.163 as its baseline because that version follows all three changes.